**Q: How much header work should I budget for the `anthropic` Python 1.x upgrade? We use `default_headers` and `extra_headers` in lots of places.**

Usually very little. The SDK now merges headers case-insensitively: a later entry replaces an earlier one with the same name, whatever the casing. Two patterns need fixing.

A `bytes` value now raises, so call `.decode()` on it. And if you spelled one name in two casings so that both lines were sent, only the later survives; send a single comma-joined value.

```python
# Before
default_headers={"X-Label": "blue", "x-label": "green", "X-Build": build_bytes}

# On 1.x
default_headers={"X-Label": "blue,green", "X-Build": build_bytes.decode()}
```

The duplicate-casing change is a project-owner decision, since it depends on whether the code relied on both lines.